Before letting Claude run shell commands on a repository he just cloned, a QA engineer named Ilya wants to know whether those commands are confined or run freely. He also has one command that he wants to exempt from the confinement. He works in VS Code's chat panel.

The Claude Code VS Code extension answers both questions through the **Sandbox** entry in its command menu. Ilya types `/` in the prompt box and selects **Sandbox**, which requires extension v2.1.280 or later. The entry shows whether Claude's Bash commands run sandboxed. It also lets him switch the sandbox mode and add excluded commands, which is where he adds the command he wants to exempt. If his extension is older than v2.1.280, he needs to update it to use this entry.